**Stop serving the old certificate on Helm (Claude Enterprise MCP tunnels)**

"Stop serving the old certificate" follows the deployment of a certificate from the new certificate authority (CA) when you replace the CA of a server certificate you supplied to a Claude Enterprise MCP tunnel. On Helm, the step is a rollout restart, run in each cluster:

```bash
kubectl -n mcp-tunnel rollout restart deployment/mcp-tunnel
```

The step is complete when the rollout has ended and this listing shows no old pod:

```bash
kubectl -n mcp-tunnel get pods -l app.kubernetes.io/component=gateway
```